GitLab is listed on the Claude Marketplace as a "Powered by Claude" product. The listing describes GitLab as a unified DevSecOps platform, meaning one that brings development, security and operations work together. It names three groups of users: developers, security teams and platform teams. According to the listing, these groups use GitLab to plan, build, secure and ship software.